**`--from-trusted` in `axt-verify`**

`--from-trusted` is the flag for passing `axt-verify`, Anthropic's verifier for the Access Transparency transparency log (beta), an archived checkpoint whose signing key has since rotated out. Use it in place of `--from` for such archives. A checkpoint is the log's signed commitment to its entries, and archived ones keep verifying after a planned signing key rotation because earlier keys stay listed in the log's verifier key set.